**Another Claude Enterprise org's block on other accounts is locking our users out of our org in Claude Desktop. What do I send their admins?**

Send them your organization's ID and ask them to add it to their **Allowed organizations** list. You'll find the ID in your Enterprise Admin Console on the **Connection** page (**Organization settings > Desktop 3P > Connection**): under **Desktop sign-in**, copy **Value**. The change has to be made by their administrators, since the list belongs to their organization. If they don't use the admin console, tell them the list is in **Organization settings > Organization and access**, under **Security**.